The Lusha plugin for Claude provides six signal tools, four recommendation tools, and three further tools beyond its search and prospecting set. The Claude marketplace listing names them as follows:

```
signals_contacts_get
signals_contacts_search
signals_contact_filters
signals_companies_get
signals_companies_search
signals_company_filters
recommendations_companies
recommendations_companies_filters
recommendations_contacts
recommendations_contacts_filters
website_visits_search
account_usage
purchase_options
```

Both the signal tools and the recommendation tools are split evenly between contacts and companies.